A nonprofit's pilot project has ended, and Mei, the volunteer who looks after its systems, wants to retire the federated access policy that was made for the pilot in the nonprofit's Claude organization. She needs the exact request.

The policy is a federation rule, and the Claude API's beta organization reference lists Archive Federation Rule for it. The method is **POST**, and the path is the rule's own path followed by `/archive`:

```
POST /v1/organizations/federation_rules/{federation_rule_id}/archive
```

The `/archive` suffix matters, because a **POST** to the same path without it is Update Federation Rule. Mei fills in `{federation_rule_id}` with the pilot rule's ID. She authenticates with an OAuth access token that has the `org:admin` scope, taken from `ant auth login --scope org:admin` or a workload identity federation rule, since this endpoint does not accept Admin API keys.